**Events that start a Claude Approvals classifier run**

A classifier run answers a question about a pull request for an approval rule. It can start when a pull request opens ready for review, is marked ready, is reopened, or is retargeted. A push that changes the diff can start one too, and so can a rerun of the Claude Approvals check. After you merge a policy file change, such as one that ends observe mode, Approvals automatically evaluates some open pull requests, which can start a run on each. Claude Approvals is in public beta on Team and Enterprise plans.